A sync job that pushes individual spend limits to a Claude Enterprise organization every night does not pile up duplicate overrides, and it has no need to delete an old override first. Sending `"90000"` for a member whose monthly override is `"75000"` (cents for USD, so $900.00 replacing $750.00) changes the existing one. The Spend Limits API works this way because `POST /v1/organizations/spend_limits` is an upsert keyed on `(scope, period)`, that is, the user and the recurring window. The job's Enterprise Admin API key must carry the `write:spend_limits` scope.